# Worked trace: one failed download, three strings

An agent using the beta browser toolset in Anthropic's Python SDK tries to fetch a report from a staging server. The driver, meaning the developer's class that operates the browser, emits three strings along the way. The TypeScript SDK treats them the same.

**String 1: the URL.** The driver's state report lists the download's URL as `https://qa:hunter2@staging.example.com/report.csv`. Claude reads it whole, username and password included, because the SDK never parses these URLs. Its handling is limited to three things: line breaks and other control characters become spaces, the ends are trimmed, and each URL is cut at 4,096 characters. Tab URLs and the URL returned by `navigate` get identical treatment, so the path in a `file:` URL and the contents of a `data:` URL come through too. Claude sees what the driver wrote, so the driver is the place to remove anything unwanted.

**String 2: the download's error.** The download fails, and the driver reports `cannot write /srv/agent/tmp/report.csv`. That directory name is now in front of Claude. Local paths aren't masked in a failed download's error, nor in three other places: a member's error text, a dismissed dialog's message and the line that an action such as `left_click` returns.

**String 3: the refusal.** A later call is turned down by the developer's file policy, which raises `ToolError` with the text `blocked: /srv/agent/private is off limits`. Claude receives the message as an error result, word for word, and the run moves on. A `ToolError` from a URL policy or a `confirm` callable is forwarded just as literally. A better message is `That file isn't allowed.`, which conveys the refusal and contains no path.